A developer who edits an agent in Claude Managed Agents (beta) may notice that a session created an hour earlier still behaves the old way. Existing sessions hold on to their starting version of the agent, and the edit reaches new sessions that pin no version. The edit itself is made with `agents.update()`, which keeps the agent's ID and adds a new version whenever something in the agent changes.